The plan a maintenance planner sends in is crowded with walls, air lines, aisle names and boxes marked only with short codes, and he worries that a column will end up reported as a mill. The Claude for Manufacturing daily-production-report skill treats machines as labelled shapes. Walls, dimension lines, utilities, doors, columns, aisle names and notes are ignored. A box with no label is not assumed to be a machine; Claude counts it and asks about it. Where machines carry codes such as `M-04` and the drawing has a legend or key, the key is read before the machines. The label stays verbatim as `M-04`, the key supplies the name used to propose the matching asset, and the proposal says that the name came from the key.